`deployments.create()` is the SDK call that sets up a scheduled agent in Claude Managed Agents. It takes `schedule`, `initial_events` and `async_tools`, and it is called after the agent and environment IDs exist. The file-based alternative is `deployments/<name>.md`, added to the same `ant apply` command as the other definitions. Either way the deployment belongs to setup and not to runtime: no kickoff is sent per run, so the app needs no session loop. Deployments are in beta and newer than the rest of Managed Agents, so an installed SDK or CLI may not expose them.